**The `/thesis` command in Anthropic's equity-research plugin**

Anthropic's GitHub repository anthropics/financial-services, titled "Claude for Financial Services", holds reference agents, skills and data connectors for investment banking, equity research, private equity and wealth management. Its vertical plugins bundle skills, slash commands and data connectors by financial-services vertical. The `/thesis` slash command belongs to the equity-research vertical plugin and is defined in the file plugins/vertical-plugins/equity-research/commands/thesis.md. The complete definition is short:

```markdown
---
description: Create or update an investment thesis
argument-hint: "[company ticker]"
---

Load the `thesis-tracker` skill to create a new thesis or update an existing one with new data points.

If a ticker is provided, use it. Otherwise ask the user which position to review.
```

The header between the two `---` lines has two fields. The description, "Create or update an investment thesis", states the command's purpose. The argument hint, "[company ticker]", shows that the expected argument is a company ticker.

Below the header are the instructions to Claude. The first directs Claude to load the skill named `thesis-tracker`, which serves two jobs: writing a new investment thesis, or bringing an existing thesis up to date with new data points. The second instruction settles which company is meant. A ticker supplied with the command is the one Claude is told to use, and when no ticker is given, Claude is told to ask the user which position to review.

The repository's README warns that nothing in it constitutes investment, legal, tax or accounting advice. It states that the agents draft analyst work product for review by a qualified professional and do not make investment recommendations.